**Claude directory developer portal**

The developer portal at claude.ai/directory/manage is where developers submit to the Claude directory. Both the Claude plugin and its MCP server, entered as a connector, are submitted from there. Submission is open to anyone on a paid Claude plan. On Team and Enterprise plans, an Owner is the one who submits.